Chainguard Harness is a security product that Anthropic named among the November 4, 2026 additions to Claude Marketplace. It builds applications from source inside an isolated microVM (a lightweight virtual machine) and then probes the live app for exploitable vulnerabilities. According to Anthropic's description, it helps teams fix what Claude finds, and it offers custom remediation recommendations for vulnerabilities that are reproducible.